**Questions and answers about the Google Ads Optimizer listing**

*Who makes Google Ads Optimizer, and what does its Verified label mean?*
Automations.app makes the plugin, whose full name in the Claude marketplace is Google Ads Optimizer - Automations.app. Its developer tier is Verified. The marketplace explains the tier this way: "Verified plugins come from developers whose identity Anthropic has verified."

*How many skills come with it?*
There are 10, and the listing calls them instruction-only skills.

*Under which marketplace categories does it appear?*
It is listed under Marketing and under APIs.

*Which skill produces a plan once an audit exists?*
That is the job of `google-ads-action-plan`. Its starting point is a Google Ads audit, and its result is an optimization plan. The listing describes the plan as prioritized and review-ready.

*What does such a plan contain?*
Three elements are named: evidence, owners and guardrails. A team that already holds an audit of its Google Ads account, and wants the findings ranked with an owner assigned, would use `google-ads-action-plan` for that step.